**`awaySummaryEnabled`, `askUserQuestionTimeout` and `showClearContextOnPlanAccept` in the Code tab**

These three Claude Code settings are among those that have a different effect, or no visible one, in a local session of Claude Desktop's Code tab, because the Code tab replaces the terminal interface.

- `awaySummaryEnabled` has no effect.
- `askUserQuestionTimeout` doesn't apply, so a question from Claude stays open for a user to answer.
- `showClearContextOnPlanAccept` gives users no clear-context option when they approve a plan.

All three still apply in the terminal, so they can be left set.